A game studio's C# tool generates flavor text for quest items. It works on the lead programmer's machine even though nobody put a key in the code or the environment, yet on a fresh build server every call to Claude comes back with a 401 error.

The explanation lies in how the Anthropic C# SDK finds credentials. `AnthropicClient` needs a credential to call the Claude API, and the API answers with a 401 error when there is none. Setting the `ApiKey` or `AuthToken` property is not mandatory, however, since the client can find a credential from a CLI sign-in or from Workload Identity Federation. In this studio the lead had signed in through the CLI, and the server had nothing for the client to find.

The fix is to give the server a credential, for instance through Workload Identity Federation or by setting the `ANTHROPIC_API_KEY` environment variable.